The `anthropic-workspace-id` header tells the Claude API which workspace a request runs in. Its value is a workspace ID, as in this example:

```
anthropic-workspace-id: wrkspc_01AbCdEfGhJkLmNpQrStUvWx
```

The header is required when the credential is a Developer API key scoped to the organization. Anthropic's client SDK fills in the authentication, version and content-type headers, but with such a key the developer has to pass `anthropic-workspace-id` personally.